A product designer shared her checkout redesign for review in a Slack thread, and the reviewers have gone quiet. She dislikes nagging colleagues and isn't sure how to word a request that hands the chasing off.

Claude Tag can follow the review until it is approved. In that thread she pastes:

```text
@Claude every weekday, check the design review discussed in this thread. If it's gone two weekdays with no reviewer reply, nudge them here; when an approval lands, post that it's done. Done means approved, not just commented on.
```

The prompt sets a schedule (every weekday), a trigger for nudging (two weekdays without a reviewer reply), a place for the nudge (the thread), and a finish line. Its last sentence defines "done", which any approval-chasing prompt should include.